**Q: A developer just handed me a feature branch and I have to work out what to retest. We use Qase. Does the Quality Supervisor plugin have anything for that?**

It does: the component is `analyzing-change-impact`. According to the Claude marketplace listing for Quality Supervisor, it analyzes what a feature branch changes and produces two things. One is an impact analysis written for QA. The other is what the listing calls a "regression/new checklist".

Both are grounded in the project's existing Qase cases, so the cases your team already has in Qase are the basis for the output. The listing says to use it when someone asks for an impact analysis.